`platform_agent_session_created`, `platform_agent_session_archived` and `platform_agent_session_deleted` are among the agent session activity types in the Claude API's compliance activity feed, `GET /v1/compliance/activities`. They record, in turn, that an agent session was created on the API platform, archived on it, or deleted from it. All three include `session_id`, a required string in the form "session_01HX...". An excerpt of one, with the other fields omitted:

```json
{
  "type": "platform_agent_session_created",
  "session_id": "session_01HX..."
}
```